**Q: I'm documenting our firewall rules for Claude for M365 and need a one-line justification for `claude.ai` and `api.anthropic.com`. What does each do?**

When your organization signs in with Claude accounts and uses the Anthropic API (the 1P configuration), `claude.ai` covers Anthropic OAuth sign-in and feature-flag evaluation. `api.anthropic.com` carries Claude inference, file uploads, code-execution containers, each user's list of MCP connectors, and diagnostic traces. Both are always required there.

The entry looks different if you sign in with Microsoft Entra ID and send inference to an LLM gateway, Amazon Bedrock, Vertex AI, or Microsoft Foundry (the 3P configuration). In that case the always-required entry is `claude.ai/api/`, and its job is feature-flag evaluation without sign-in.